**Exchange connectivity at Optiver: why each new connection took four weeks**

Optiver is a global technology- and research-driven trading firm. It was founded in 1986 on the floor of the European Options Exchange in Amsterdam, and it provides liquidity across more than 100 exchanges using its own capital. Anthropic's customer case study on the firm, which uses Claude Code, counts 2,000 people writing code across engineering, trading and research in APAC, the US and EMEA. The models, systems and strategies they develop sit behind more than 10 million trades a day.

Trading on any exchange requires Optiver's systems to connect to it, and every exchange runs its own version of the protocols that carry orders and prices. Each connection therefore needs a session-management component, which is the software responsible for login, heartbeats, message sequencing and error recovery.

Before coding agents, one such component took about four weeks to produce. That time went to reading the protocol, building, testing, expert review and exchange certification. David Gross, Head of Options Technology at Optiver, described the work this way: "Most of it felt like work we'd done before, but never quite identically, so the repetition never fully collapsed into reuse."

Two pressures pulled against each other. Delay had a cost, because Optiver can't quote on an exchange until it is connected. Haste carried a risk, because an error in the connection can send unintended orders to market. Optiver ranked correctness above an earlier launch. In a regulated, competitive market, safety and accuracy come first, and any faster way of building connections had to clear the same quality bar as the four-week process.